The moment a cached prefix goes cold is available to a Claude Code status line script (v2.1.251 or later) as a Unix epoch timestamp in seconds, matching the unit of `rate_limits.*.resets_at`. The field is `prompt_cache.expires_at`. Expect `null` there if the latest response had no cache tokens to report. The lifetime behind that timestamp, `"5m"` or `"1h"`, is in `prompt_cache.ttl`.

```bash
jq -r '.prompt_cache.expires_at // empty'
```